Switching a Claude API request from Claude Opus 5.6 to Claude Mythos 5.2 without setting effort changes the level applied from `medium` to `high`. The cause is the per-model default effort: `medium` for Opus 5.6, Claude Sonnet 5.6 and Claude Haiku 5.5, and `high` for Mythos 5.2 and Claude Fable 5.2. Thinking mode stays the same across that switch, because both models have always-on adaptive thinking, where the model chooses its amount of thinking. Fable 5.2 and Sonnet 5.6 share that always-on status. The one model of the five marked only "Adaptive" is Claude Haiku 5.5.